Daniel, an IT administrator at a logistics firm on Claude Enterprise, has several keys in his secrets manager. He wants a nightly inventory of where the company's Plugins are kept and does not know which key will work.

The inventory comes from List Plugin Marketplaces, `GET /v1/organizations/plugin_marketplaces`, part of the Claude API's Plugins API. It lists plugin marketplaces, the places Plugins live in, and accepts two kinds of credential:

- An Admin API key with the `read:plugins` or `read:org_audit` scope.
- A Compliance Access Key with the `read:compliance_org_data` scope, which is accepted only while the Compliance API is enabled.

If Daniel picks the Compliance Access Key, the job depends on the Compliance API staying enabled. An Admin API key with `read:plugins` or `read:org_audit` carries no such condition. The Plugins API is unavailable to Claude Platform (Claude Console) organizations and to organizations with HIPAA readiness enabled.